**Is refusals and fallback pricing only an Opus thing, or does it cover Sonnet and Haiku too?**

It covers more than Opus. Refusals and fallback pricing on Claude Platform, the rules for which declined requests are billed and what a retry on another model adds, applies to twelve models:

- **Fable:** `claude-fable-5-2`, `claude-fable-5-1`, `claude-fable-5`
- **Mythos:** `claude-mythos-5-2`, `claude-mythos-5-1`, `claude-mythos-5`
- **Opus:** `claude-opus-5-6`, `claude-opus-5-5`, `claude-opus-5`
- **Sonnet:** `claude-sonnet-5-6`, `claude-sonnet-5-5`
- **Haiku:** `claude-haiku-5-5`

Two Sonnet models and one Haiku model are included. Match your exact model ID against the list, since coverage is stated per version. For these models, a billed refusal costs what any other request costs at that model's prices.